**The beta header `experimental-claude-tag-2026-10-21`**

`experimental-claude-tag-2026-10-21` is the beta header of the Claude Tag API, the interface that reports which Claude settings apply in each Slack channel, where each value comes from, and where Bundles (named sets of access such as connectors and repositories) are attached. The API has beta status. Access is limited by organization type: it is available to Claude Enterprise organizations only.